**Showing the company what /on-brand enforces**

Colleagues who use a shared brand skill may want to see which rules it currently applies. In Claude Cowork you can give them a readable overview by sending "Publish a one-page summary of what /on-brand enforces as an artifact for the whole company." Guidelines and the skill change over time, so repeat the request after each change to the skill to bring the page up to date. The published page is a brand-compliance summary, shared as an artifact.